The word "never" in an instruction is absolute for Claude Fable 5.2, so any exception has to be stated explicitly. A developer who wants the model to keep responsibility over file deletion should avoid this wording:

```text
never delete files
```

This version names the condition for the action:

```text
ask for approval before deleting files
```